Testing how `download_cli.py` in claude-agent-sdk-python handles an empty download takes its own `curl` stub, one that does `: > "$out"` on the output file. The regular stub in the repository's verify skill cannot produce that case just by having `CURL_BODY`, the variable holding the fake response body, set to nothing. The cause is the expansion `${CURL_BODY:-default}`, under which an empty body counts as unset.